**Claude Models on Google Cloud (Anthropic managed): 401 and 403 checks**

Claude Models on Google Cloud (Anthropic managed) has Google Cloud check each request before forwarding it to Anthropic. On this platform, a 401 can mean a problem with your Google Cloud credentials. For a 403, verify two things: that `claude.googleapis.com` is enabled on your project, and that the caller's IAM role allows the request. A 403 that says `Permission 'UNKNOWN' denied` is different, and points to the request's path.